`anthropic_beta_claude_tag_slack_channel` is a data source in the Anthropic Terraform provider, which is in public beta and may have breaking changes. It reads one Slack channel that has been set up for Claude Tag. By default it returns the settings that the channel stores. With `include_inherited`, it returns the settings that apply in the channel instead.

```hcl
data "anthropic_beta_claude_tag_slack_channel" "example" {
  id = var.channel_id
}
```